Folder layout, a file format named `SKILL.md`, and a defined loading behavior are the three topics that describe how one Claude Platform feature is put together. The feature is Agent Skills. Anyone planning to build a skill starts from the idea that it is organized as a folder structure, with `SKILL.md` as the format the skill follows.